SEP-2243, the Model Context Protocol proposal on Streamable HTTP headers (created 2026-02-04), assigns different duties to servers and to network intermediaries such as load balancers and proxies. For a header value with invalid Base64 padding or characters, or for a header missing while the body has the value, the server MUST reject with HTTP 400 plus a JSON-RPC error code. That code is `HeaderMismatch`: `-32001` in the SEP, `-32020` in the current specification. An intermediary MAY reject with a 400 status code.